To give Claude Anthropic's tools for SQL, data exploration, visualization and dashboards, a user starts by registering the GitHub repository that holds them as a marketplace:

```
claude plugin marketplace add anthropics/knowledge-work-plugins
```

With the marketplace added, one more command installs the plugin, identified by its name followed by `@` and the marketplace name:

```
claude plugin install data@knowledge-work-plugins
```

The plugin that these two commands install, `data`, is the Data Analyst plugin.